# All Wallets or Specific Wallets: Two Scopes for a Tres Finance Commit

Step 3 of the `tres-data-collection-commit` skill, part of the TRES Finance plugin for Claude Code, asks which wallets a Commit (the Tres Finance on-chain data collection run) should cover. The two answers lead to different amounts of work before the mutation can be called.

| | All wallets | Specific wallets |
|---|---|---|
| Coverage | Every wallet in the org | Only the wallets the user picks |
| `internalAccountIds` | `null`, passed explicitly or by omitting the field from the mutation variables | A list of internal account `id` values |
| Wallet selection | None | The user chooses from a fetched list |

On the specific-wallets path, the skill has Claude retrieve the real wallets from Tres with this GraphQL query:

```graphql
query ListWalletsForCommit {
  internalAccount {
    totalCount
    results {
      id
      name
      identifier
      parentPlatform
    }
  }
}
```

Each wallet is then presented by name, short address and platform in a numbered plain-text list. An org with more than about 25 wallets sees the first 25, and the user is told that replying with wallet names, addresses or IDs will narrow the choice.

Replies may be informal, such as "the three Ethereum ones" or "IDs 123, 456, 789". Whatever the wording, the skill tells Claude to resolve it to `id` values first and never to call the mutation with an unresolved name. When a named wallet cannot be resolved with confidence, Claude is to ask the user to clarify and is not to guess.